Viktor built a tutoring app where a student returns to the same conversation over several evenings. He adds up the cost reported after each visit, and long-running students appear far more expensive than their activity suggests.

He is counting earlier visits repeatedly. In the Claude Agent SDK, a session is a series of `query()` calls linked by a session ID through the `resume` option. The results of a resumed call report the session's whole spend, earlier calls included, and not just that call's own cost. Summing `total_cost_usd` across those resumed calls therefore inflates the figure; the most recent resumed call's result already covers the session. Independent `query()` calls behave differently: each result reflects only the cost of that individual call. This scoping applies in both the TypeScript and Python SDKs, and the amounts are client-side estimates that should not be used to bill students.